**Q: Do I need to make my own certs for an MCP tunnel? And does the mcp-tunnels plugin check my machine first?**

You don't have to craft the certificates by hand, and it does check first. The mcp-tunnels plugin's `/create-docker-mcp-tunnel` command opens with a preflight step that checks four things: Docker, Docker Compose, OpenSSL and outbound connectivity. Its certificates step, which comes after you create the tunnel in the Claude Console, uses OpenSSL to generate a CA (certificate authority) and a server certificate. Those certificates carry the exact extensions that the MCP tunnel requires. You then upload the CA certificate, `ca.crt`, in the Console.